# FAQ for a Research Team Loading an Archive into Claude Sonnet 4.6

**Can we include charts and scanned pages along with the text?**
Yes. Claude Sonnet 4.6 reads both text and images. What it produces is text.

**How much material fits in one request?**
The context window holds 1M tokens. Converting that into words depends on the tokenizer, which is the scheme that splits text into tokens. Claude Opus 4.7 introduced the current tokenizer, on which 1M tokens is roughly 555k words or 2.5M Unicode characters. Models from before that change fit about 750k words in the same 1M tokens. As a smaller yardstick, 200k tokens is roughly 150k words. Two models with identical context windows can thus hold different amounts of prose.

**We ask many questions of the same archive. What does prompt caching cost?**
On Claude Sonnet 4.6, storing content costs more than sending it as normal input at $3 per million tokens (MTok): a 5-minute cache write is $3.75 / MTok and a 1-hour write is $6 / MTok. Reading cached content back costs $0.30 / MTok on this model.

**Will the model already know recent events in our field?**
Its knowledge is most extensive and reliable through August 2025, although its training data runs to January 2026. For comparison, the reliable cutoff is October 2026 on Claude Sonnet 5.6 and Claude Opus 5.6, and June 2026 on Claude Fable 5.2 and Claude Haiku 5.5.

**Our project lasts several years. Is this model a safe base?**
Claude Sonnet 4.6 dates from February 17, 2026 and is marked "Active (legacy)". It remains available, with retirement no sooner than February 17, 2027. For a long project, consider migrating to the current Sonnet model, Claude Sonnet 5.6.